**When abbreviations or specific terms disturb the ranking**

A user who writes "eng team" or types an incident code such as INC-2023-Q4-011 may get a less relevant passage listed first. Imperfect ordering on queries with abbreviations or specific terms is a limitation of hybrid retrieval, meaning vector search plus BM25. The remedy taught in Claude Academy's "Claude with Amazon Bedrock" course is to let Claude sort the merged results by relevance, a technique named LLM-based re-ranking.